Someone looking for an unsubscribe option for Claude Academy emails won't find one. At present Academy sends a single kind of message, and that message serves as a transactional record of a credential rather than something to opt out of. It arrives when a learner earns a badge for a course, and it is the completion notification.